Non-promptable is a classification for offerings built on Claude, and qualifying for it takes limits that the product enforces. In practice, the product restricts the input end customers can submit, the output they can view, or both of these. A system prompt is a helpful piece of that design. It does not meet the requirement when it is the only measure in place, because the restriction has to come from the product as well.